**Q: For skills a user has turned off, I planned to keep them in the Agent Skills list and just return an error if the model tries to load one. Is that fine?**

Hide them instead. A filtered skill should be left out of the skill catalog entirely rather than listed and then blocked at activation time. Removing it prevents the model from wasting turns trying to load something it can't use.

There are three common reasons to exclude a skill from the catalog:

- The user has disabled it in settings.
- A permission system denies access to it.
- The skill has opted out of model-driven activation, for example through a `disable-model-invocation` flag.